**Three kinds of output to distrust while async tools run**

The first thing a call returns, the late result that arrives further along in the conversation, and the output of every other tool during the wait can all carry text from outside your control. A Claude Platform application using async tools treats each of them as untrusted. It also keeps them out of `system` prompts and plain user `text` blocks, delivering them in `tool_result` blocks. This lowers the risk of prompt injection but does not remove it.